**The `modern` protocol era in the MCP Inspector**

`modern` is the value of the MCP Inspector's per-server `protocolEra` setting that pins exactly protocol version `2026-07-28`. The mode has no fallback. A server that is not modern, such as a legacy one built for MCP before that revision, makes the connection fail loudly. This differs from `auto`, which probes `server/discover` and falls back to `initialize`, and from `legacy`, the default, which sends a plain `initialize`.